# Timeline of a Captioned Session in the Zoom Video SDK for Web

This timeline follows an example web app through one session, using calls from the live transcription guide in the Zoom plugin for Claude (anthropics/knowledge-work-plugins).

**After joining.** The app calls `client.getLiveTranscriptionClient()` and stores the result as `transcriptionClient`, the object that holds the transcription methods.

**Checking the state.** A call to `getLiveTranscriptionStatus()` returns a status object, and the app logs three of its fields.

```javascript
const status = transcriptionClient.getLiveTranscriptionStatus();

console.log('Transcription enabled:', status.isLiveTranscriptionEnabled);
console.log('Caption language:', status.captionLanguage);
console.log('Translation settings:', status.translatedSetting);
```

**Starting.** The app runs `await transcriptionClient.startLiveTranscription()`. As in the guide, the call sits in a try/catch block, and the catch branch logs the failure.

**Someone speaks.** Text comes in through the `caption-message` event. A message whose `done` field is false is an interim result and is updated in place. A message whose `done` field is true is final and stays on display permanently. The two display functions below belong to the app.

```javascript
client.on('caption-message', (payload) => {
  const { text, displayName, done } = payload;

  if (done) {
    addFinalTranscription(displayName, text);
  } else {
    updateInterimTranscription(displayName, text);
  }
});
```

**Translation goes on, then off.** With `LiveTranscriptionLanguage` imported from `@zoom/videosdk`, the app awaits `setTranslationLanguage(LiveTranscriptionLanguage.Spanish)` to translate transcriptions into Spanish. Later it awaits `setTranslationLanguage()` with an empty argument list, which disables translation.

**Caption settings change.** Three events, each delivering a boolean, keep the interface current. On `caption-language-lock`, the app disables the language selector when the host has locked the language and enables it otherwise. On `caption-enable`, it shows or hides the caption UI according to the value. On `caption-host-disable` with a true value, meaning that the host disabled captions, it hides the caption UI.